How much of a fund's records Claude can view depends on who has signed in. According to Ceviche's listing in the Claude marketplace, Claude's visibility equals what that person can see in Ceviche, the finance operations platform for venture funds, and goes no further. The sign-in uses the person's Ceviche account, and the plugin that works this way is Ceviche MCP.